**Decision guide: organization instructions or individual user instructions?**

On Claude Team and Enterprise plans, guidance for Claude can live at two levels. Organization instructions are written by Owners and Primary Owners, apply to all people in the organization in chat, Claude Cowork, and Claude Code, and are visible only to Owners and above. Individual user instructions are written by each user, affect only that user's conversations, and can be viewed or edited only by that user.

**Choose organization instructions when the behavior should be the same in every conversation.** Tone requirements, formatting standards, compliance guidance, and shared context fit here. Typical cases are telling Claude that "our product" means Acme Cloud, that "claims" refers to insurance claims and not legal claims, or that HR policy questions go to an HR contact instead of getting specific policy advice.

**Choose individual user instructions when the preference belongs to one person.** They still apply to anything the organization instructions don't address, so an owner doesn't need to cover every personal preference centrally.

**Expect the organization level to win a direct conflict.** Suppose the organization instruction is "Always respond in formal English" and a user's instruction is "use a casual tone." Claude responds formally. A user who wants to depart from an organization-wide rule therefore shouldn't count on an individual instruction to override it.

**Verify the outcome where the two levels collide.** The precedence relies on prompt-level instructions, and behavior may vary in rare edge cases involving directly contradictory instructions. Test the instructions to confirm that the results match what you expect.